A recruiter for a logistics firm ends the day with three different chores: look up an applicant for a warehouse supervisor role, send a message to another applicant, and work out how the hiring pipeline is doing. She would like to ask for each one in plain sentences.

With the Breezy HR MCP integration, a plugin on the Claude marketplace that connects Claude to a Breezy Hire instance, users complete tasks in natural language. The range of tasks runs from viewing candidate and position data to emailing candidates and analyzing hiring pipelines and workflows. Her three chores fall within that range: the lookup is viewing candidate data, the message is emailing a candidate, and the last is pipeline analysis. She might type, "Show me the candidates for the warehouse supervisor position," and then continue with the other requests in the same everyday wording.